**Denominators in the Clarity Insights Skills plugin**

A rate is a numerator divided by a denominator, and two skills in Clarity Insights Skills - Automations.app, a Claude marketplace plugin for Microsoft Clarity, are explicit about how denominators are handled. Both belong to a set of 17 skills whose coverage, as the marketplace listing states it, runs from behavioral metric contracts, heatmap confidence and click and scroll diagnosis through conversion maps, content and user intent, performance and script errors, funnel evidence and cohort mix to export limits and consent-aware CRO (conversion rate optimization) decisions.

The skill `clarity-cohort-mix-decomposition` takes a change in an aggregate Clarity behavior rate and explains it in two parts. One part is the within-cohort rates, meaning the rate inside each group. The other is change in composition, where the groups are defined by device, source or page template. The listing specifies that this separation uses a compatible numerator and denominator.

In `clarity-conversion-map-contract`, the setting is e-commerce. The skill interprets Microsoft Clarity conversion maps and the associations between clicked areas and outcomes. Three disciplines are named for it: relying on the exact displayed definitions, using separate revenue denominators, and applying guardrails against causal claims.

The two rules differ in emphasis. The cohort skill requires that the numerator and denominator be compatible with each other when a rate change is split into its parts. The conversion map skill requires that revenue denominators be kept separate when clicked-area outcomes are interpreted.